**Flat attributes become nested ones in Python per-user cost code**

The user and the amount sat directly on each row of the legacy Claude Enterprise call `client.beta.organization.analytics.user_cost_report.list(...)`:

```python
for row in rows:
    if row.actor.type == "user_actor":
        print(f"{row.actor.user_id}: {row.amount}")
```

With rows from `client.beta.organization.analytics.cost.list(...)` grouped by `actor`, both values are one level deeper, and the actor needs a `None` check:

```python
for row in rows:
    actor = row.group.actor
    if actor is not None and actor.type == "user_actor":
        print(actor.user_id, row.cost.amount)
```

This is the row layout of the beta Usage and Cost Analytics API: a per-row `starting_at` and `ending_at`, dimensions inside `group`, and metrics inside `usage` or `cost`.